# Design note: the site safety check in Claude Desktop's built-in browser

Claude Desktop on third-party (3P) deployments can include a browser inside the app, where both users and Claude open web pages and work with them. The managed-configuration key `builtinBrowserEnabled` allows it. The key is a boolean, false by default, available since version 2.2553.0, and set automatically in the Admin Console. Sign-ins to sites in this browser stay on the device until they are cleared.

## What is checked

The app compares the address of each public site with Anthropic's site safety list on `releases.claude.com`. This covers sites that open in the browser and sites that are framed in it. The query is removed from the address first.

## What is never sent

The app does not send private addresses, names that resolve to private addresses, names with an internal suffix, or single-label names. A name under a public domain is treated differently: it is checked even when the organization's VPN is the only place where it resolves.

## Who the check identifies

The check is made signed out and carries no account, organization or device identifier. An Admin Console organization is the exception. There the check is signed in and is made on the host that serves the configuration.

## What a failed check does

A failed check does not stop people from browsing. It does keep Claude's page tools off for that site. For this reason, an administrator who sets `builtinBrowserEnabled` to `true` should allow `releases.claude.com` through the firewall as part of the same rollout.